A wholesale baker sorts his accounts by total sales and calls the names at the top his best customers. Some of them, though, pay late, and one stopped ordering after a short run.

Total sales alone is the wrong sort order, according to the lead-finder skill in Anthropic's Small Business plugin. When it derives an Ideal Customer Profile (a description of the customers worth finding more of), it ranks by value. The skill's guide defines a customer worth having as one that pays well, pays on time, and stays, and it ranks on all three:

```
value = total revenue x tenure in years, discounted for slow payment
```

Tenure is how many years the customer has been with the business. Under this formula the baker's late payers are marked down, and the account that left early earns little credit for tenure.